An analyst asks her firm's document search tool how one supplier's revenue changed last quarter. The right passage exists, but it reads only "revenue grew by a modest amount over the prior period," with no company name or date, and the tool never surfaces it.

This is a known weakness of traditional Retrieval Augmented Generation (RAG), the technique that lets Claude answer from a document collection. Traditional RAG usually cuts documents into smaller pieces, called chunks, so that retrieval stays efficient. Chunking serves many applications well, but trouble arises when a single chunk carries too little context on its own. The Claude Cookbook guide "Enhancing RAG with contextual retrieval" (September 13, 2024) targets exactly this gap with Contextual Embeddings, which add relevant context to every chunk before the chunk is embedded, meaning converted into a vector for search.